The parsing reference of plugin-dev's plugin-settings skill reads a single string field with a `grep` and `sed` pipeline. `FRONTMATTER` holds the YAML block already extracted from a `.claude/plugin-name.local.md` file. `grep` picks the line that begins with the field name, and `sed` removes that name with its colon and following spaces. A second `sed` is appended when the value is quoted, to strip the surrounding double quotes.

```bash
# Simple value
VALUE=$(echo "$FRONTMATTER" | grep '^field_name:' | sed 's/field_name: *//')

# Quoted value (removes surrounding quotes)
VALUE=$(echo "$FRONTMATTER" | grep '^field_name:' | sed 's/field_name: *//' | sed 's/^"\(.*\)"$/\1/')
```